"Pro, Max, and Ultra plans" is the name of a collection in the Claude Help Center. It brings three of Claude's plans under one heading and treats them as paid plans: the Pro plan, the Max plan, and the Ultra plan. Inside it, the articles are sorted into a General group plus one group for each of the three plans.